Rafael runs CI for a game studio and has two Claude workflows. One answers mentions in comments, and the other runs a fixed prompt on pull requests. Both occasionally fail before Claude does any work, and he assumed only the comment workflow cared about who started it.

The Claude Code GitHub Action screens the triggering actor, meaning the account behind the event, in both modes: interactive mode (no `prompt` input) and automation mode (a `prompt` input is set). Two checks run before Claude starts, and the run fails when either one rejects the actor.

The write access check requires the triggering user on issue and pull request events to have write access to the repository. The human actor check applies to every event and rejects bots that aren't listed in `allowed_bots`. Rafael should look at who triggered each failed run, since passing one check isn't enough.